**Q: Our data lead has the Snowflake key we want Claude Tag to use in Slack. I really don't want her pasting it to me. Can she enter it herself?**

Yes, with a setup link, provided the credential type supports one. In Claude Tag, open the service's connect form and click **Copy setup link for another admin**, then send her that link. When she opens it, she signs in to your Claude organization and submits the credential there, so you never collect the secret. Despite the button's wording, the person who opens the link doesn't need an admin role.

Two conditions apply. Setup links work only for the Bearer and Basic credential types and can't carry path prefixes, and the submitted credential stays inactive until you approve it. Adding connectors requires the **Owner** role or the **Claude Tag Admin** permission on your side.